A newsroom's fact-gathering tool was set up a while ago, with a lead agent, several research helpers and a stronger model for guidance, all in one list. The maintainer wants to drop the guidance model and leave everything else as it is.

The agent uses Claude Managed Agents (beta) with the older `coordinator` multiagent type, where the advisor (the model consulted mid-turn) is an entry in the `agents` list. To remove it, she updates the agent by sending its `multiagent` block again, still of type `coordinator`, with the advisor entry left out of `agents` and the research helpers kept in.

A second agent in the same newsroom has the advisor as its only entry. For that one, the update sends `"multiagent": null`.

Neither agent should be sent a `multiagent_20261001` block that disables the advisor, because a change of type replaces the whole block.